Where the deadline tracker lives, which channel carries the review queue and where case directories sit are settings that Anthropic's legal-clinic plugin files under Workflow in a clinic's saved profile. Document storage, Slack and court e-filing status, plus fallbacks, go under Integrations. Memo scaffolds, client letter templates and the supervisor guide format go under Outputs. The clinic's handbook, form libraries, sample memos, template letters and jurisdiction rules are its Seed documents. Users reach all four groups through the `/legal-clinic:customize` skill.